On one shift, a facility charge reviewer meets a dressing handed to a patient, a swab taken by staff and an infectious-disease test sent to the lab. He is unsure how much documentation each needs before it can be coded.

Each has a condition on the checklist for HCPCS Level II (one letter plus four digits) in the procedure-coding skill, published in Anthropic's anthropics/healthcare repository. Dispensed supplies such as sterile saline, dressings, trays and ostomy supplies take A-codes when the note or supply record names the specific item. High-throughput infectious-disease lab tests take U-codes when the lab order or result names the specific assay platform. Specimen collection by facility staff counts when it is a documented swab or draw that the facility bills separately from the lab test.

He should look for the named dressing, the named platform, and a documented swab billed apart from the test.